**Got a 409 renaming a federation rule. Cause?**

The name is already taken. In the Claude API's beta Update Federation Rule endpoint (`POST /v1/organizations/federation_rules/{federation_rule_id}`), the `name` body parameter replaces the rule's slug identifier, which must be unique within the organization, and a duplicate name returns 409. The slug is made of lowercase letters, digits and hyphens, and it is 1 to 255 characters long. Choose a name that no other federation rule in your organization uses and send the update again:

```json
{"name": "prod-deploy-pipeline"}
```